**"fallbacks: Extra inputs are not permitted" — did I misspell something?**

*First attempt at server-side fallback with Claude, and I get a 400:*

```text
fallbacks: Extra inputs are not permitted
```

The spelling is fine. This `invalid_request_error` has two possible causes.

One is a missing beta. Server-side fallback, which retries a refused request on another model, needs an accepted `server-side-fallback` beta on the request. Send `server-side-fallback-2026-07-01`.

The other is the platform you're calling, which may not take the `fallbacks` field at all. The beta is available on the Claude API and on Claude Models on Google Cloud (Anthropic managed). Where the field isn't accepted, use client-side fallback.